Sofia is building a gardening helper for a nursery's website. She wants Claude to look things up online, but only on a handful of horticulture sites the nursery's staff trust, not random forums. Her current plan is to build a search function and filter the results by hand.

The web search tool covers this. It is one of the tools Anthropic provides for Claude, and it can be limited to the sites the developer chooses. Sofia would give Claude the web search tool through the Messages API and restrict it to the nursery's list. The Claude Academy course "Tool use with the Messages API" teaches how to do so, after its lessons on making a developer's own tools more reliable.